**Quick check: do the `openssl` fingerprint commands for Claude Enterprise MCP tunnels apply to every release of the tunnel stack?**

No. The commands that print the fingerprint of the tunnel's certificate authority (CA) are meant for release 3.0.0 or later. If an install runs something older, the fingerprint comes from your Anthropic account team, so ask them for it.

While you wait for their answer, revoke no certificate. The fingerprint is what tells you which CA under **Certificates** on the tunnel's page belongs to the install. Without it you could have the wrong CA revoked, and requests fail immediately on any install still using a revoked CA, until an Owner adds it again or you replace it.